**Briefing: Known Drift in the Zoom Rivet Samples**

*Background.* The Zoom plugin for Claude, a partner-built plugin in anthropics/knowledge-work-plugins, includes a skill for the Zoom Rivet SDK. Its validation covered `zoom/rivet-javascript`, `zoom/Rivet-Server-Sample`, `zoom/isv-rivet-starter` and `zoom/rivet-javascript-sample`. Alongside the patterns it confirmed, the skill recorded drift: places where samples and documentation contradict one another or have fallen behind.

*Documentation paths.* Some Rivet docs and samples point to older Team Chat documentation paths containing `team-chat-apps`. The current docs may route differently.

*Environment variables.* The sample repositories do not agree on naming. The skill observed `StS_*` names, `WEBHOOK_SECRET_TOKEN` and per-module keys across them. Its answer is a standardized set of names, kept in the skill's `environment-variables.md` file.

*Ports.* A command in a sample's README can suggest that one port is in use. According to the skill, the module receivers (the servers started for each module's client) may in fact be on `base+1`, meaning one above the base port, or on ports assigned per module.

*What the skill advises.* Two of its recommendations respond to this kind of inconsistency. The sample repositories should be read as patterns and not as a strict source of truth. And before each release, the TypeDoc and the changelog should be checked again. For a team copying from a sample, that means treating a link, a variable name or a port number found there as something to verify.